**Follow-up questions to a worker that already finished?**

*Say my coordinator asks a helper to review a set of log files, gets the report, and ten steps later wants detail on one finding. Does it have to re-brief a new helper from zero? This is Claude Managed Agents.*

It doesn't have to. In a multiagent session of Claude Managed Agents (beta), each agent works in a thread, which is its own event stream with its own conversation history, and threads are persistent. The coordinator, meaning the agent that delegates, can send a follow-up to a subagent it called earlier, and that subagent still has its prior turns. In your case the helper that reviewed the logs keeps the earlier exchange in its history and can answer the later question from there.